**Refusal billing and `ant apply` guidance inside Claude Code**

Keeping Managed Agents resources as version-controlled files is the job for which Claude Code 2.1.282 (September 24, 2026) began recommending this command:

```
ant apply
```

That release also revised its guidance on refusals: one that happens mid-stream is billed at normal rates, and one that comes before any output counts against rate limits. Both updates were made to the `claude-api` skill.